The import wizard in Claude Desktop on 3P, the desktop app configured with a third-party inference provider, needs five hosts while a user signs in and fetches an export: claude.ai, hcaptcha.com, *.hcaptcha.com, api.anthropic.com, and storage.googleapis.com. Keep them open until the cutoff date, which is the last day users can access work in claude.ai. Importing an export file that has already been downloaded needs none of these hosts.